Sofía is writing a weather tool for a sailing-club chatbot in Go. Sometimes the tool is called with an empty city. Her first draft catches the problem and hand-builds a text result reading "ERROR: no city", because she fears that returning a real Go error would end the conversation.

The Anthropic Go SDK's tool runner makes that workaround unnecessary. She can return an ordinary error from the handler:

```go
func handler(ctx context.Context, input MyInput) (anthropic.BetaToolResultBlockParamContentUnion, error) {
	if input.City == "" {
		return anthropic.BetaToolResultBlockParamContentUnion{}, errors.New("city is required")
	}
	// ...
}
```

The runner automatically converts a tool execution error into an error result. The text "city is required" is sent back to Claude as a tool result with `is_error: true`, which gives the model the chance to recover or try a different approach.